**How to create an internal organization and set up Enterprise Frontier Safeguards in it**

These steps are for a company that offers Enterprise Frontier Safeguards (EFS, in beta) to its customers and wants to create an internal organization, the separate organization for its staff's use of Claude.

1. **Settle the order of operations.** If the organization that carries your customers' traffic has Legacy zero data retention (Legacy ZDR) for the whole organization, accept the EFS terms before you create the internal organization. Legacy ZDR is copied to the new organization only in that order.
2. **Start in the Verification Portal** (portal.anthropic.com). Select the organization that carries your customers' traffic, find the **Enterprise Frontier Safeguards** card under **Programs**, and follow its setup steps. The same card is used to link an existing organization.
3. **Hold your traffic if a copy is pending.** When the portal says it copies ZDR to the organization you create, send nothing from it until Legacy ZDR is on there. Requests sent earlier are retained. Your other organizations aren't affected.
4. **Confirm the copy.** In the Claude Console, switch to the internal organization and reload the Data retention page at platform.claude.com/data-controls/retention. Look under **Policy for new workspaces**: **Legacy ZDR** replaces **Anthropic managed** once it's on. Ask your Anthropic account team if it doesn't turn on.
5. **Set up EFS** in a new workspace in the internal organization.
6. **Prepare to send requests.** An organization created in the portal needs its own credits or a contract first. If you also use US-only inference, check that each of its workspaces has that setting before sending requests.